**The `model` override in the road trip planner**

The `model` override in the road trip planner quickstart (anthropics/claude-quickstarts) is checked on the server against `src/lib/models.ts`, and the model picker draws on that same list. In the header, the picker shows `session.agent.model` as returned in the API response, never client state. The quickstart's `CLAUDE.md` gives the reason: an override must be visible as the resolved snapshot, or the demo proves nothing.